# Review of a Claude Enterprise cost-control plan

An admin drafted the plan below for a Claude Enterprise organization. Reviewer comments follow each line.

**Plan: "A script will update every spend limit through the Admin API."**
Narrow this. The Admin API sets and clears per-user overrides. Group, seat-type and org-level limits and pooled group budgets have to be configured in Organization settings.

**Plan: "The same script will maintain groups and project tags."**
This works, but note that both are beta. The user-management endpoints, in beta for Enterprise organizations, create groups, add or remove members and read custom roles. For project tags, the API lists them, adds values to a tag's list and sets the tags on a project.

**Plan: "More time at limit proves that the caps are working."**
Read it the other way. Time at limit, shown at Organization settings > Usage, measures how often members reach their spend limits, and an increase means that people are being blocked mid-task. Treat it as a test of whether the limits fit real work. The same page lets you raise a default or lift the limits of the members who hit them.

**Plan: "Warn staff that hitting a cap destroys unfinished work."**
Correct this before sending. Existing output is preserved, and the in-flight request completes. Further requests are blocked, so a multi-step Claude Code or Claude Cowork task may pause until an admin raises the limit or the reset arrives at 00:00 UTC on the 1st of the month.

**Plan: "Our default model guarantees what people use."**
A default applies to new conversations, and users can choose another model. The selector also keeps a user's last choice unless Always start with the default model is on. Add the guidance: Sonnet for most everyday tasks, Opus for complex multi-step work such as coding, chosen at the start of a task.